**Q: How do you get a commerce agent to show a product carousel or an itinerary reliably?**

Make each UI component a tool. That is the pattern Anthropic's guide "A guide to the anatomy of effective commerce agents" (September 2, 2026) says has held up. The work splits three ways:

1. The model calls a presentation tool, such as `present_products`, `present_itinerary` or `present_plan_comparison`, with typed arguments.
2. Your server validates and enriches the call, then emits an event.
3. Your client renders it.

History also becomes simpler. Since the components are tool calls, they already sit in the messages array in native format, so reloading an old conversation requires no re-parsing.